**Q: I remember that changing the effort level in Claude Code would turn ultracode off. Do I still need to watch for that?**

Only on versions before v2.1.284. Ultracode is the Claude Code setting under which Claude orchestrates dynamic workflows for substantive tasks, and before v2.1.284 it was bound to `xhigh` effort in three ways:

* Turning ultracode on set the session to `xhigh`.
* Picking another effort level turned ultracode off.
* An effort cap below `xhigh` made ultracode unavailable.

From v2.1.284, ultracode can stay on at other levels. Picking a level in the `/effort` slider or `/model` picker leaves it as it was, and when an effort cap sets the session's level, ultracode stays on at that level.